**`thinking-binding-controls-2026-08-01` and production evidence of enforcement**

The `thinking-binding-controls-2026-08-01` beta header, sent alone without `prefix_mismatch_behavior`, exposes failures of the preserved-thinking check on Claude API requests that got no error. Such a response carries one `thinking_mismatch_allowed` entry for each `thinking` block that failed to match its conversation. The other evidence of what production experiences is 400s from the check on some requests. This is useful on models such as Claude Opus 5.5, where the error might or might not occur.